An analyst's reporting job, maintained by Henrik, failed while the SDK was continuing a long turn on its own. He tried again, expecting to pick up midway, and saw output charged twice.

For message threads (beta) in the Anthropic Ruby SDK, that is the defined behavior. After an automatic resume fails, or after leaving its stream, trying again starts the call over. Output is billed again, and tools can run again.

Some state carries over. The thread keeps that call's container, and it keeps the call's `system_` and `tools` if that call created the thread. The call's other params must be passed again, or the thread's own are used.

If the failed call was the one that started the container, Henrik uses `thread.update` before trying again, setting `container` to `nil`, or to just its `skills` if it has any.